**Following a coordinator and its subagents live**

Watching a multiagent team while it works is possible in Claude Managed Agents because event deltas stream per thread, covering the coordinator and its subagents. The same platform lets a session be seeded through `initial_events`, lets each agent have its own model effort, and lets agents be updated with no version round trip. All four techniques appear together, applied to a curriculum team, in the July 2026 Claude Cookbook recipe "Multiagent: watch a curriculum team work in real time."